`project_status` appears on every row returned by `/v1/organizations/analytics/projects`, where the Claude Enterprise Analytics API reports the new projects experience. Its value is `active` or `archived`, and it is `null` for a deleted project. The `project_name` field is `null` in three cases: the project is private, the project was deleted, or the project has no name.